Tools are the model-controlled server primitive in the Model Context Protocol (MCP) specification, version 2026-07-28. They are functions exposed to the LLM (large language model) so that it can take actions. In the MCP control hierarchy, Tools are the entry assigned to the model, whereas users control Prompts and the application controls Resources.